A travel planning app has one itinerary assistant, but a single customer demo calls for different instructions focused on rail trips. The developer's habit has been to clone the whole assistant for each such occasion, and the copies are piling up.

Claude Managed Agents offers a third form of the `agent` parameter for this case. When creating a session, a running instance of a stored agent, she passes `{type: "agent_with_overrides", id, version?, ...}`. It can override `model`, `system`, `tools`, `mcp_servers` or `skills`, and the change applies to that session only. The `version` field is optional in this form. With the TypeScript SDK:

```ts
const session = await client.beta.sessions.create({
  agent: {
    type: "agent_with_overrides",
    id: agent.id,
    system: "You plan itineraries that use rail travel.",
  },
  environment_id: environmentId,
  title: "Rail demo",
});
```

Sessions that reference the agent by plain ID still get its stored system prompt, so no clone is needed.